The voice dictation shortcut for quick entry in Claude Desktop on Mac lets a user press Caps Lock to speak a message to Claude. It is optional and disabled by default, because it takes over the Caps Lock key. To enable it, check the box for **Turn on shortcut** in the voice dictation prompt and click "Continue." Voice dictation requires macOS 14 or later.